Bidders at an online livestock auction ask questions while the clock runs, so the site's assistant pays a premium for quicker answers from Claude Opus 5. Its Messages API requests on the Claude API carry `speed: "fast"` and the `fast-mode-2026-02-01` beta header.

This is fast mode, which Claude Opus 5 supports in research preview with that header. Claude Fable 5.2 supports it in Messages API requests on the Claude API without the header. The developer can delete the header or leave it, since requests that send it keep working.

The `speed: "fast"` setting should stay only if fast mode is available for the model being adopted. When it stays, re-baseline cost against fast mode prices: $16 USD per million input tokens and $80 USD per million output tokens for Claude Fable 5.2, compared with $10 USD and $50 USD for Claude Opus 5.